**What would have to change for `slab/` versions to lose their protection?**

*Reviewing our EFS bucket config and want to know which settings are load-bearing.*

Two settings carry it. In an Amazon S3 bucket used with Enterprise Frontier Safeguards (EFS, in beta), only the lifecycle rules can permanently delete an object version under `slab/`, and that holds as long as both of these remain true:

- Versioning is on.
- The bucket policy keeps its `NobodyHardDeletesSlabVersions` statement.

That statement denies `s3:DeleteObjectVersion` under `slab/` to every person and role. Your administrators are covered, and so are Anthropic's roles. If versioning is switched off or the statement is removed from the policy, you can no longer count on the guarantee.